**Do I need a computational background for AI Fluency for Scientists?**

*I'm a bench biologist and have barely touched an AI tool. I assumed the Claude Academy course for scientists was really meant for bioinformatics people who already work with models. Should I skip it?*

You don't need to skip it, because you are part of the intended audience. AI Fluency for Scientists (beta) on Claude Academy is aimed at working scientists in the life sciences, and that covers bench, computational and clinical work alike. Computational researchers are one of three groups named, alongside people at the bench and in the clinic. The course also asks for no prior AI experience, so being new to these tools is not a barrier.